**Per-channel spend on the Claude Tag usage page**

Per-channel spend, on the Claude Tag usage page at `claude.ai/admin-settings/usage/claude-tag`, shows how much each Slack channel has spent against its limit in the current billing period. Usage covered by a promotional credit isn't counted there and shows as $0.00. For list-price spend that includes covered usage, use the **Spend by channel** table at `claude.ai/analytics/claude-tag`.